What viewers wrote in chat during a broadcast can be retrieved through Claude, either by reading the messages or by downloading the complete chat history of a past broadcast. The tools involved are `list_event_chat_messages` for the messages and `get_event_chat_history_download_url` for the history download. Both belong to Restream, the live streaming plugin in the Claude marketplace.